A business reporter is researching who really controls an Indonesian listed company and whether its insiders have been trading its shares. Shareholder composition data from the Invezgo connector for Claude fits that research. For Indonesian stocks, the marketplace listing names owners above 1% and owners above 5%, KSEI ownership broken down by investor type, insider transactions and shareholder relationships. The two thresholds let the reporter look at the largest holders and then at a wider group of sizable ones, while the relationship data speaks to how holders are linked. One way to begin is the listing's example prompt, "Who are the biggest shareholders of BBRI?", with the ticker changed to the company under study. The reporter signs in with OAuth and needs an active ADVANCE, PRIME, MAX or ELITE Invezgo plan.